**Reading a usage chart: token counts rose after switching to Claude 4.7**

An analyst notices that a nightly job summarizing English meeting transcripts shows a step up in input tokens. The transcripts are no longer than before, and the only change that week was a move from an earlier Claude model to Claude 4.7.

**First explanation to consider.** A token is the smallest unit of text a language model processes, and a tokenizer is what divides text into tokens. Claude 4.7 and later models, along with Claude Mythos Preview, use a newer tokenizer that produces approximately 30 percent more tokens for the same text than earlier models do.

**Checking the size of the step.** Suppose one night's transcripts total 700,000 English characters. On models before the newer tokenizer, a token represents approximately 3.5 English characters, which suggests about 200,000 tokens. Adding roughly 30 percent gives about 260,000 tokens on Claude 4.7. A step near that size is consistent with the tokenizer change.

**Limits of this arithmetic.** Both figures are approximations. The 3.5 ratio belongs to English on the earlier models, and characters per token on Claude depend on the model as well as the language, so transcripts in another language cannot be checked this way.

**Confirming it.** Exact numbers come from token counting, run with the model the application will use. The analyst takes one transcript and counts it twice, once with the earlier model and once with Claude 4.7, then compares the results. Future forecasts for the job use the Claude 4.7 counts.